**Updating a vault credential in the Claude API**

In the Claude API, a vault holds credentials, and each credential stores authentication settings under its own identifier. The beta endpoint Update a Credential changes one that already exists:

```
POST /v1/vaults/{vault_id}/credentials/{credential_id}
```

Two path parameters locate the target. `vault_id` identifies the vault that contains the credential, and `credential_id` is the unique identifier of the credential to update.

The request body has three parameters, and all of them are optional:

- `auth` carries new authentication settings.
- `display_name` sets a new human-readable name of 1 to 255 characters.
- `metadata` carries a patch to the credential's metadata.

Because none is required, a request that only renames a credential can leave `auth` out.

When `auth` is present, its `type` field names one of three kinds of credential: `"mcp_oauth"` for an MCP OAuth credential, `"static_bearer"` for a static bearer token, or `"environment_variable"` for an environment variable credential. The value has to match the type that the credential already has. A credential's type can't be changed, so the field states which kind is being updated and offers no way to convert one kind into another. A `static_bearer` credential stays a `static_bearer` credential through every update.

The endpoint returns a `BetaManagedAgentsCredential` object, which represents the credential as stored in the vault. Sensitive fields are never returned in responses. For a static bearer credential, for example, the `auth` portion of the response can look like this, with no token in it:

```json
{
  "mcp_server_url": "https://example-server.modelcontextprotocol.io/sse",
  "type": "static_bearer"
}
```